The Set up Cowork banner appears for new users of Claude Cowork. It launches the same guided flow as typing `/setup-claude` in a new conversation: picking a role, installing a plugin for that role, and connecting the tools the plugin uses. The `/setup-claude` skill is not limited to first-time use, and it works anytime the user wants to revisit the setup.